Amira acts for property buyers in Australia and has just received a contract. She wants to start a review, see how it is progressing and get the outcome, and she asks which tools in Claude correspond to those needs.

The InfoTrack plugin in the Claude marketplace lists five contract review tools:

```
contract_review__create-contract-review
contract_review__get-contract-review-status
contract_review__get-contract-review-result
contract_review__get-contract-review-report-link
contract_review__get-contract-summary
```

One is named for creating a review. The other four are named for getting something: the review's status, its result, a link to its report and a contract summary. Amira notes the spelling when she records them, because after the `contract_review__` prefix these names use hyphens, while InfoTrack's `contract_prep__` tools use underscores throughout.